**Q: I'm new to contributing here. There's an npm package that would save me a lot of code in anthropic-sdk-typescript. Can I just add it?**

Only if it's absolutely necessary. The CLAUDE.md of anthropic-sdk-typescript tells contributors to avoid a new runtime dependency short of that bar. If the package serves an optional integration, the integration must not add its dependency for users who don't use it. The repository's `zod` dependency, for instance, is an optional peer dependency, because callers pass their own zod schemas to the helpers and the SDK has to use the caller's copy. Where an optional dependency can be missing at runtime, the code that needs it fails with an error that names the package to install.